**`.git/config`, `.git/hooks`, and `.git` in a launcher's sandbox profile**

These paths make up the repository's Git configuration that a corporate launcher's `sandbox-exec` profile should guard on macOS for Claude Desktop on 3P Code sessions. The profile should deny Claude's commands any write to `.git/config` and `.git/hooks`, and should keep them from moving `.git`. Write the rules as patterns instead of one full path. Claude Code's own sandbox does the same and denies other paths there too. One consequence to expect: commands that run `git init`, `git clone`, `git remote add`, or `git worktree add` will fail.